**Setting up Entra sign-in for Foundry in Claude Desktop on 3P. Which tenant ID, and which key?**

The key is `inferenceFoundryTenantId`, which the app shows as "Entra ID tenant ID". Give it the directory (tenant) ID of the Entra ID app registration that has the Cognitive Services scope. It is a string, available since version 1.9255.0. The same registration's application (client) ID belongs in a different key, `inferenceFoundryClientId`. The tenant key is labeled "Consent required": delivered by a bootstrap server, it by default applies only after the user approves it, unless machine-scoped device management set that server's address. In an MDM profile, the local configuration file or the Enterprise Admin Console, no approval is needed.